**Do I need to look up the original call to know which tool produced a result?**

*My Inference hooks server builds a map of call IDs just to learn the tool behind each output. It feels clumsy. Also, how do screenshots come through?*

For tool identity, the map is unnecessary. A `tool_result` block in Inference hooks (a Claude Enterprise feature) carries `tool_name`, so your AI security server's policy can condition on the tool directly. Like many fields, it can be `null` when unknown. To reach the call itself, `tool_use_id` holds the `id` of the matching `tool_use` block.

The output is in `content` as text, with parts joined by newlines. Binary parts such as images become placeholder markers, and raw bytes are never sent. `is_error` reports whether the call failed.